# Fable and usage credits in Claude Code

Claude Fable models are the most capable models in Claude Code, and they are not always paid for out of a subscription's included limits. Depending on the plan and the seat tier, Fable usage can bill to usage credits instead. The `/model` picker signals this case by printing "Requires usage credits" on the Fable row.

An interactive session can show a consent prompt about this billing. It offers two answers: continue on Fable using usage credits, or switch to your default model. The prompt can also be dismissed, and the result depends on when it appeared. If it came up because you selected a Fable model with `/model`, dismissing it leaves you on the model you were already using. If it came up mid-session, Claude Code either ends the turn or carries the turn on with your default model.

The mid-session prompt normally stays open until someone answers it. Four kinds of session are exceptions, where it can close at the `dialogExpiry` deadline, which is five minutes by default:

- a session with Remote Control connected
- a split-pane teammate session
- a background session
- a session in an Agent SDK application such as VS Code

When that deadline passes, Claude Code ends the turn and does not send the request. The session's model is left as it was, so the next message on Fable brings the prompt back. Sending a message while the prompt is still open can end the turn in the same way.